ACoS reports and search term reports for Amazon Ads can be run in Claude, according to a plugin listing in the Claude marketplace. The listing credits both report types to Markifact's Amazon Ads MCP. A user looking for either kind of report would find that MCP in the plugin titled Amazon Ads by Markifact, which is presented as a way to create, manage and report on Amazon Ads in Claude.